# Decision guide: which Claude API route to use for tunnel certificates

A team building a tool that reports the certificates on its tunnels has two decisions to make.

## Tunnels API or Admin API?

The Claude API has two sets of tunnel endpoints. The Admin API endpoints live at `/v1/organizations/tunnels`. The Tunnels API, under `/v1/tunnels`, supersedes them.

- **For new code,** the Tunnels API is the successor. Its List Tunnel Certificates endpoint, `GET /v1/tunnels/{tunnel_id}/certificates`, returns the certificates registered on a given tunnel.
- **For existing code on the Admin API routes,** the `/v1/organizations/tunnels` endpoints stay available during a migration window, which gives the team time to move over.

Choosing the Tunnels API comes with conditions. It is in research preview, so every call must send `anthropic-beta: mcp-tunnels-2026-06-22`. It can also change with no deprecation period, which means the team cannot count on an old behavior being kept for a while after a change. Keeping the tunnel calls in one small module makes such changes easier to absorb.

## Include archived certificates or not?

List Tunnel Certificates leaves archived certificates out by default. The optional query parameter `include_archived` is a boolean that controls this:

| Goal of the tool | Setting |
|---|---|
| Show only certificates that are not archived | Omit `include_archived`, since it defaults to false |
| Show archived certificates alongside the rest | Send `include_archived=true` |